**`offline_access` and repeated sign-ins with Claude**

`offline_access` is the scope that gives an app a refresh token in signing in with Claude, a Beta Service, and it affects what happens when the same person signs in twice. If both sign-ins include `offline_access` and request nothing beyond the sign-in scopes (`openid`, `email`, `profile`, `offline_access`), the newer one can end the earlier tokens. The earlier refresh token stops working at the code exchange, and the earlier access token follows within a few minutes. Tokens held on another device are affected too.